**Q: A teammate mentioned the Dazzer plugin for Claude. What does it actually do?**

Dazzer is a plugin listed in the Claude plugin marketplace, and it provides a shared memory. You and your team's AI tools read from that memory and save to it. The listing sums it up as "Dazzer for your AI: a memory you and your team's AI tools read from and save to."

The plugin does two things. It connects your AI to Dazzer, where you sign in with your Dazzer account. It also adds Dazzer's rules for using the memory, packaged as skills. Those skills cover matters such as when to save work, how to correct a record, and how to check what is recorded before answering.